# Troubleshooting Claude Code Plugins

A plugin packages Claude Code components such as skills, agents, hooks and MCP server configs into one install. These entries cover common surprises.

**Each hook runs twice while I test a plugin I packaged.**
You copied your `hooks` object into the plugin's `hooks/hooks.json` and started a trial session with its folder, for example:

```
claude --plugin-dir ./svg-splitter-review
```

The original `hooks` object is still in `settings.json`, so both copies fire. Once the plugin works, take the `hooks` object out of `settings.json` and delete the originals from `.claude`. The doubling continues until you do.

**My own PreToolUse hook and a plugin's PreToolUse hook both fire.**
This is the intended behavior. A plugin never overwrites your configuration, and its components run next to yours. Hooks stack, with neither replacing the other. Skills, agents and commands avoid clashes differently: they are namespaced under the plugin's name.

**The install summary mentions `/reload-plugins`. Do I need to run it?**
Usually not. The summary after an install either reports that the plugin is already active in the session or names `/reload-plugins`, and Claude Code performs that reload itself.

**The reload warned that my next message would re-read the whole conversation.**
This is the one situation that calls for action from you. Run `/reload-plugins --force` to activate the plugin anyway.

**I don't know what a plugin added, or I want it gone.**
Open the plugin panel, which shows everything an installed plugin added and lets you manage or uninstall it. To look for a different plugin, use the Discover tab, where the plugins on your marketplaces are listed for searching and picking.